Within the broader "AI for Good" initiative, Anthropic's customer case study identifies one important partnership in social services and files it under the category "Beneficial Deployments." The partnership aims to let social workers make better-informed decisions while spending less of their time on administrative work. The partner is Binti, a child welfare technology company that built Claude into its platform through the Claude Platform.